Anyone reading the git log later can tell which part of a Claude app an eval covers and what it first scored, provided the commit message records both. Take a flow stored at `.claude/hillclimb/ticket-routing/`: its message would mention `ticket-routing` along with the baseline number. Naming the flow and the baseline score is what `/claude-api build-eval` asks of the message when it commits an eval, with or without transcripts.